Farmers asking an agricultural equipment dealer about hydraulic faults bring complicated questions, and the dealer's developer would prefer a more advanced model for the Claude support chatbot. It was struck from the shortlist because customers would wait longer in front of a spinner for the finished answer.

That decision deserves a second look with streaming in place. Streaming shows the response progressively as it is generated. In some cases it makes it possible to use more advanced models with higher base latencies, because the progressive display mitigates the impact of longer processing times. The effect holds in some cases and is not guaranteed for every chatbot.

To try it, the developer uses the Anthropic Streaming API, has the front end handle incoming chunks of text, and displays each chunk as it arrives.